An `already_registered` failure on the Admin API's activate request for Amazon S3 External Storage (customer-owned storage for Enterprise Frontier Safeguards, in beta) has a staged fix. If another organization has used this AWS account, you can keep the account: check that you deployed Anthropic's setup file for this bucket, then call activate again. If the check still fails, or no other organization has used the account, choose a new bucket name with a key and roles of its own, and register the new bucket. Tell your Anthropic account team if the new bucket fails in the same way.